A junior administrator at a media company has a spreadsheet of integrations to bar from Claude, listed by display name. She is filling in the URL of the API call and cannot tell which value belongs at the end of the path.

The Set Connector Request Block endpoint takes one path parameter, `directory_connector_id`, a string:

```
POST /v1/organizations/connector_request_blocks/{directory_connector_id}
```

The value is the ID of the connector's listing in the connector directory, and it is prefixed `mcpd_`. It is the same ID that appears as `directory_connector.id` on Connector Requests and on Connector Request Blocks. If a member has already asked for the connector, she can copy `directory_connector.id` from its Connector Request into her spreadsheet and use it in the path. The endpoint is part of the beta Connectors API, for Claude Enterprise organizations only, except those with HIPAA readiness enabled.